**Reading the user, attendees, meeting details and SDK version in Zoom Client View**

To find the SDK version in the Zoom Meeting SDK Web Client View, an app calls `getWebSDKVersion` on the global `ZoomMtg` object and supplies a `success` callback; details of the meeting come the same way from `getCurrentMeetingInfo`. The current user is found at `res.result.currentUser` in the response given to the `success` callback of `getCurrentUser`. For the full set of attendees, the call takes an empty object, and its name keeps "list" in lowercase: `getAttendeeslist`.

```javascript
// Get all attendees
ZoomMtg.getAttendeeslist({});

// Get current user
ZoomMtg.getCurrentUser({
  success: (res) => console.log(res.result.currentUser)
});
```